**Q: Can a `/ship` or `/steward` watch run in a background session in Claude Code?**

No, not since Claude Code v2.1.331, which changed two things. First, it stopped a `/ship` or `/steward` watch from starting in a background session, meaning a Claude Code conversation that keeps running without a terminal attached. Second, it stopped `/background` from moving a session to the background while one of those watches is on.

Earlier versions handled both cases differently. Before v2.1.331, a watch could start inside a background session. Running `/background` during a watch also went through, but the session moved and the watch ended. Background sessions are managed from agent view (`claude agents`), which is in research preview, so this behavior depends on the version that you have installed.